**Q: Do a rule's classifiers all kick off at once in Claude Approvals?**

A: Not by default. The `run` key in the policy file, `.claude/approvals.yml`, sets whether a rule's own classifiers (such as `claude/code_review`, whose answer a condition can read) start in turn or together. It takes `sequential` or `parallel`, and the file-level default is `sequential`, so they start one after another. Put `run: parallel` at the top level to change the default for that file's rules, or put it on a single rule. A rule that doesn't set `run` uses the file's value.

```yaml
  - purpose: "One person is enough when both checks look good."
    paths: ["src/**"]
    run: parallel
    verdict: { claude: comments, seats: 2 }
    override:
      - { if: "claude/code_review = pass AND repo/change_risk <= medium", verdict: { claude: approves, seats: 1 } }
```